**Submitting a pile of requests and collecting the answers later**

Devon, a data engineer at a used-book marketplace, loops over listings and calls Claude once per listing, babysitting the script. He would rather hand over everything and come back.

The Batch API on the Claude API queues independent requests asynchronously. With the Python SDK, he creates the batch with a `custom_id` (his own label) and `params` for each request, polls until `processing_status` equals `"ended"`, then reads the results. Each result is matched by `res.custom_id`, and only results of type `"succeeded"` are read through `res.result.message`.

```python
import time
import anthropic

client = anthropic.Anthropic()

# listings: dicts with "id" and "text"; MODEL: a model ID
batch = client.messages.batches.create(
    requests=[
        {
            "custom_id": item["id"],
            "params": {
                "model": MODEL,
                "max_tokens": 16_000,
                "messages": [{"role": "user", "content": item["text"]}],
            },
        }
        for item in listings
    ]
)

while client.messages.batches.retrieve(batch.id).processing_status != "ended":
    time.sleep(10)

answers, failed = {}, []
for res in client.messages.batches.results(batch.id):
    if res.result.type != "succeeded":
        failed.append(res.custom_id)
        continue
    answers[res.custom_id] = res.result.message
```